Nobody on the two-person IT team at a regional logistics firm watches alerts overnight, and drivers' dispatchers use Claude Enterprise at all hours. The team wants an outside party to handle suspicious activity whenever it happens. eSentire Atlas integrates with the Claude Compliance API to deliver 24/7 managed detection and response for Claude usage. eSentire ingests activity events and conversation content, correlates them with endpoint, identity, and cloud telemetry, and investigates and responds to threats and policy violations on the customer's behalf.

To supply that data, the firm's Primary Owner turns on the Compliance API in Organization settings > API, since only that role can. The Primary Owner or an Owner then clicks "+Create key" under Keys, and the firm connects to eSentire. Conversation content comes through the API for Claude Enterprise; it isn't available for Claude Platform.